`MyDelegate` is the C++ delegate class in the live transcription example for the Zoom Video SDK for Windows, part of the partner-built Zoom plugin in the anthropics/knowledge-work-plugins GitHub repository. It derives from `IZoomVideoSDKDelegate`, the SDK's callback interface. Its constructor creates a `TranscriptionManager`, the example's own wrapper class for transcription, and its `onSessionJoin()` override calls `StartTranscription()` on that manager.

```cpp
class MyDelegate : public IZoomVideoSDKDelegate {
private:
    TranscriptionManager* m_transcription;

public:
    MyDelegate(IZoomVideoSDK* sdk) {
        m_transcription = new TranscriptionManager(sdk);
    }

    void onSessionJoin() override {
        m_transcription->StartTranscription();
    }
};
```